`scope_id` is an optional string query parameter of List Files (`GET /v1/files`) in the Claude API's beta Files API. It filters by scope, the context in which a file was created, so that only files associated with the given scope are returned. A session ID is an example of such a value. Here `$SESSION_ID` holds one:

```bash
curl "https://api.anthropic.com/v1/files?scope_id=$SESSION_ID" \
    -H 'anthropic-version: 2026-10-21' \
    -H "Authorization: Bearer $ANTHROPIC_API_KEY"
```